**Planning how long to stay on a tunnel release**

When scheduling upgrades for a Claude Enterprise MCP tunnel, you need to know where support begins and how that point moves. Anthropic announces a higher cutoff before it takes effect. Releases at or above the cutoff are supported, both their Helm charts and their images, while older chart versions fall outside support. The cutoff is Helm chart 3.0.0.